**Q: When does the Zoom plugin's example router ask the developer a follow-up question?**

It does so in two cases. The example `zoom-general` router in the Zoom plugin (Anthropic's knowledge-work-plugins repository) puts clarifying questions in the `needsClarification` array of its routing decision:

```ts
if (signals.mcp && signals.restApi) {
  needsClarification.push('Do you want deterministic REST API automation, AI-agent MCP tooling, or a hybrid of both?');
}
if (primarySkill === 'zoom-general') {
  needsClarification.push('Do you need SDK embed behavior, API resource automation, or event ingestion?');
}
```

The first question appears when the query's keywords trigger both the MCP signal and the REST API signal. The second appears when no specialized skill is chosen and the primary skill falls back to `zoom-general`, which is how unknown or low-signal prompts are handled. In every other situation the array stays empty.